*Not on the floor plan* and *On the plan, not in the data* are two lists that reports use in Anthropic's claude-for-manufacturing plugin, as the worked example in the floor layout contract shows. In that Fairview example, `HAAS-UMC-01` is in the data and on no layout row, so every report lists it under *Not on the floor plan* with its figures. `Bar saw` is on the drawing and in no data, so it is drawn as a neutral outline and listed under *On the plan, not in the data*.